**Memory Versions API (Amazon Bedrock, beta)**

The Memory Versions API for Amazon Bedrock, a beta part of the Claude API reference, has three operations on a memory store's memory versions. Listing and retrieving use GET, and redacting uses POST.

```
GET  /anthropic/v1/memory_stores/{memory_store_id}/memory_versions
GET  /anthropic/v1/memory_stores/{memory_store_id}/memory_versions/{memory_version_id}
POST /anthropic/v1/memory_stores/{memory_store_id}/memory_versions/{memory_version_id}/redact
```

All three sit under `/anthropic/v1/memory_stores/{memory_store_id}/memory_versions`. The list call uses that path unchanged, the retrieve call appends a version ID, and the redact call appends a version ID followed by `/redact`.